Web search / fetch is the Claude API's Anthropic-provided answer to two needs: information from past Claude's training cutoff (news, current events, recent docs) and the content of a specific URL. Claude issues a query or a URL, Anthropic executes the request, and the results are returned with citations. These tools are server-side, so the developer declares them in `tools` and they run on Anthropic infrastructure.